A bookkeeping app opens one agent session per client and revisits it every three weeks or so. By then, the working files have been cleaned up. The team also wants each sandbox to stay up longer after a reply. They run self-hosted Claude Managed Agents on Docker Compose.

Two variables in `.env` control idle time there. `CMA_SANDBOX_WORKSPACE_KEEP` sets how long an idle session keeps its volume, the `/workspace` storage holding the agent's files. It takes days or hours, such as `30d` or `12h`:

```bash
CMA_SANDBOX_WORKSPACE_KEEP=30d
```

`CMA_SANDBOX_MAX_IDLE` sets how long a sandbox keeps running after a turn, and its default is 1 minute.

The first variable governs the files and the second governs the running sandbox. A 30-day setting covers the three-week gap. Since session volumes share the database's disk and have no size limit, the team should watch that disk too.